# When to contact your Anthropic account team about a storage bucket

A failure of a customer-owned storage bucket calls for two messages to your Anthropic account team, one at the start and one at the end. The timeline below assumes a Claude API organization subscribed to the storage events through organization webhooks (beta).

**Message one: the bucket is unhealthy.** Send it at once when getting the bucket shows `status.healthy` as `false`. Sealed Safety Data that doesn't reach the bucket might be lost, and the problem may already be old. The check runs once a day, so `external_storage.failed` can arrive a day or more after the change in the bucket, usually about 15 minutes after the check that fails.

To learn the scope, list your workspaces with `include_default=true` and the `anthropic-beta: efs-2026-10-01` header. A workspace is affected when the bucket's ID appears in an `external_storage_id` field under its `inference_data_privacy`.

**Between the messages.** Work on the fix, then get the bucket again about a day after `status.last_checked_at`. If the flag still reads `false`, fix and recheck again. You don't notify the team again, because that step happens one time for each failure. Don't expect further alerts either, since later checks don't resend `external_storage.failed` while the bucket keeps failing.

**Message two: the bucket works again.** Send it when `status.healthy` is `true` after the failure. The flag usually changes only when the next check passes, so a correct fix can show `false` for a while. Base this message on getting the bucket, because `external_storage.recovered` might not arrive. The team can then confirm whether Anthropic needs to recover data from the failure period.